**Tutorial: comparing two prompts on one Managed Agents agent (Python SDK)**

The goal is to run a fixed set of tasks against an old and a new system prompt in Claude Managed Agents and to know exactly which configuration produced each result. A session is one stateful interaction with an agent, and it can be tied to a specific agent version.

**1. Record the baseline.** Both `agents.create()` and `agents.update()` return `version`, so save it beside the `agent_id`. If it was never saved, `GET /v1/agents/{id}` gives the latest number in `.version`. Assume the baseline is 3.

**2. Publish the candidate.** Update the agent with the new prompt and note the returned version, 4. Sessions that are already running on version 3 are not broken by the change.

**3. Start one pinned session per version.**

```python
sessions = {}
for version in (3, 4):
    sessions[version] = client.beta.sessions.create(
        agent={"type": "agent", "id": agent_id, "version": version},
        environment_id=environment_id,
    )
```

Explicit versions matter here. The string form `agent="agent_abc123"`, like an object with no `version`, resolves to whatever is latest at the moment the session is created. A comparison written that way would run the new prompt in both sessions, and rerunning it after a further update would test yet another configuration.

**4. Mind unpinned callers.** Any service that creates sessions with the string form began receiving version 4 at step 2. Pin such services to version 3 beforehand if the candidate should stay out of their traffic.

**5. Act on the result.** If version 4 performs worse, point new sessions at version 3 while the prompt is debugged. Version 3 is immutable, so it holds the same configuration it had before the update.